List Files (`GET /v1/files`), in the Claude API's beta Files API, can fail with any of the general HTTP errors and also with four specific error codes. Each code is the value of `error.details.error_code` in the response body, and each comes with HTTP status 400:

- `claude_code_key_creator_not_member`
- `cmek_key_disabled`
- `cmek_key_network_blocked`
- `organization_on_hold`